`paused_reason` is the field on a Claude Managed Agents (beta) scheduled deployment that explains why its cron triggers are suppressed. A pause request (`POST /v1/deployments/{deployment_id}/pause`) sets it to the value below. When the platform pauses the deployment itself after an unrecoverable session-creation error, such as an archived vault, `paused_reason.error.type` holds the same string as the failed run's `error.type`. Unpausing the deployment clears the field.

```json
{"type": "manual"}
```